A manuscript-feedback tool for novelists checks whether an uploaded series fits in one request by assuming 750,000 words per million tokens. The developer is adding support for more Claude models and plans to reuse that constant everywhere.

The ratio depends on the tokenizer, the component that splits text into tokens. On the current Claude tokenizer, introduced with Claude Opus 4.7, 1M tokens is roughly 555k words or 2.5M Unicode characters. Models before Claude Opus 4.7 fit about 750k words in 1M tokens.

A 650,000-word series passes the old check, yet it exceeds the roughly 555k words that a 1M-token context window holds on the current tokenizer. The tool should store a separate estimate for each tokenizer and choose by model. Both figures are approximate, so the check should leave some margin.